Atomic values that define a visual language, reusable UI elements, and common UI solutions built by combining those elements are the three parts of a design system. Their names, in the same order, are design tokens, components and patterns. This breakdown comes from the design-system skill, part of the Design plugin in Anthropic's knowledge-work-plugins repository on GitHub.